A team starting new Claude API code should default to adaptive thinking and adjust effort when it wants to control how deeply the model reasons and what that costs. The default holds even where a model also accepts a fixed token budget for thinking. Two situations are exceptions: the chosen model rejects adaptive thinking, or the team maintains older code with a thinking budget that has not been migrated yet. Those are the cases for extended thinking, the deprecated `budget_tokens` mode.